**Q: I assume Zyte Web Data for Claude Code is all or nothing, so I must go through the whole `/scrape` workflow even when I only want one step?**

That assumption is mistaken. The Zyte Web Data plugin makes individual stages available as standalone skills, each with its own command:

- `/scrape-define` builds a schema, the definition of the fields to extract.
- `/scrape-spec` explores and validates a site.
- `/scrape-codegen` generates extraction code.

Someone who wants only a schema can run `/scrape-define`, and someone who wants to explore and validate a website can run `/scrape-spec`. The `/scrape` command remains the way to go through all five stages, from defining the extraction schema to assembling the Scrapy spider.